**Do I need my own archive of Compliance API data?**

*Should we mirror everything into our own storage, or just call the API when we need something?*

Call the Claude Compliance API on demand unless data has to outlive retention or deletion. Export to your own archive in these cases:

- Your legal-hold or audit horizon for activity metadata or local session transcripts exceeds 6 years.
- Your content-retention policy is shorter than your eDiscovery horizon.
- Local session transcripts must outlast a finite custom conversation retention period.
- Chat content or remote session transcripts must be kept after deletion, as under a legal hold.
- Claude Tag session transcripts must be retained.
- A workflow might hard-delete content through the API.

Outside those cases, rely on direct retrieval and avoid maintaining a parallel copy.